**Builder chains for async tools in the Anthropic Java SDK? Client, wait tool, "still running" flag.**

Here are the client with 10 retries and the wait tool entry for `tools`, with a 600-second maximum:

```java
AnthropicOkHttpClient.builder().fromEnv().maxRetries(10).build()

ToolUnion.ofWaitTool20261101(WaitTool20261101.builder().maxWaitSeconds(600L).build())
```

The value is written as a long literal, `600L`. For the flag, add `.status(ToolResultBlockParam.Status.RUNNING)` to the chain that starts at `ToolResultBlockParam.builder()`.

That status makes the call async on the Claude Messages API: Claude gets an answer right away and keeps working, and your application sends a second `tool_result` for the same call when the slow work ends. The waiting happens on your side, because the API keeps no connection open during a wait. A block that has `status` can't also have `is_error`.